# Design note: administrator choices that shape the automatic copy in Claude Desktop on 3P

Claude Desktop on third-party (3P) can copy the chats, tasks, and Code sessions it stored on a computer under an earlier third-party configuration into the user's history. Several administrator decisions determine what users receive.

**Whether the copy runs.** Under the Enterprise Admin Console, the inference provider determines whether the copy is on or off by default, and the administrator can override that default. Outside the console, nothing is copied until the administrator turns the feature on. The import wizard's `claudeAiImport` settings `enabled` and `allowedOrganizationUuids` have no effect on the automatic copy.

**Plugin uploads.** Plugins that users uploaded come over in the same on or off state as before. Turning off plugin uploads through `userPluginUploadsEnabled` stops them from being copied.

**Where optional plugins are hosted.** An optional organization plugin that a user had on is turned on again when it comes from the organization's plugins directory, or from a marketplace hosted at the address of its gateway or bootstrap server. Plugins from other marketplaces, a git repository for example, are turned on again only with Claude Desktop 2.42304.0 or later, and only when the administrator offers the marketplace from the same repository or URL as before.

**Design and Slides.** Claude Desktop 7.37095.0 or later copies users' designs and slide decks, which show under **Artifacts** if Design and Slides are turned on. On computers where the copy already ran, they arrive at the first start on 7.37095.0 or later, provided the automatic copy is still on.